**Investigation guide: finding out who changed a memory**

Suppose `/preferences/formatting.md` said "tabs" last week and says "spaces" today, and nobody on the team remembers editing it. The file lives in a Claude Managed Agents memory store (public beta, header `agent-memory-2026-07-22`, which the SDK sets for you). A store holds text files called memories and keeps immutable snapshots of them called memory versions. The steps below use the Python SDK.

**1. Print the timeline.** Restrict the version list to the one memory:

```python
for v in client.beta.memory_stores.memory_versions.list(store.id, memory_id=mem.id):
    print(f"{v.id}: {v.operation}")
```

Results are paginated, and the most recent version comes first.

**2. Include the agent among the suspects.** A store attached to a session is mounted in the container as a directory, and the agent edits it with ordinary file tools. Such a write is versioned too, with `operation` set to `"modified"`. A host-side `memories.update` produces the same value, so `operation` alone cannot tell the two apart.

**3. Read the actor.** Every version carries `created_by`, an object whose `type` is one of `session_actor`, `api_actor` or `user_actor`. A version that was later redacted, meaning its content was scrubbed, additionally shows `redacted_at` and `redacted_by`.

**4. Narrow the search.** Besides `memory_id`, the list accepts these filters:

- `operation`, for one kind of change
- `session_id`, for a particular session
- `api_key_id`, for a particular API key
- `created_at_gte` and `created_at_lte`, for a time window

**5. Ask for the text.** By default the list returns metadata without the file body. Add `view="full"` to get `content` on each item and compare the wording across versions:

```python
for v in client.beta.memory_stores.memory_versions.list(
    store.id, memory_id=mem.id, operation="modified", view="full"
):
    print(v.id, v.content)
```